**A `manifestDeps` example for an npm package**

With `manifestDeps` in its `marketplace.json` entry, a plugin is suggested by Claude Code once Claude has read a `package.json` that depends on a given npm package. `<SDK_PACKAGE>` stands for the SDK's package name:

```json
{
  "name": "your-plugin",
  "source": "./plugins/your-plugin",
  "relevance": {
    "signals": {
      "manifestDeps": [
        {
          "file": "[/\\\\]package\\.json$",
          "pattern": "\"<SDK_PACKAGE>\"\\s*:"
        }
      ]
    }
  }
}
```

The class `[/\\\\]` accepts a forward slash or a backslash as the path separator, and `\\.` makes the dot literal. JSON requires every backslash in the regular expression to be doubled.